**Create Session without S3: the request can wait and fail**

Create Session (POST `/anthropic/v1/sessions`) in the beta Claude Managed Agents API for Amazon Bedrock behaves differently when the session has no S3 resource and no S3 skills folder. In that kind of session, a request that includes `initial_events`, the events sent right after creation, can wait for the sandbox. If the sandbox does not start, the request can fail.